The Message Batches API supports outputs of up to 300k tokens when a request carries the `output-300k-2026-03-24` beta header and targets one of nine models:

- Claude Opus 5.5, Opus 5, Opus 4.8, Opus 4.7, Opus 4.6
- Claude Sonnet 5.5, Sonnet 5, Sonnet 4.6
- Claude Haiku 5.5

Claude Mythos 5.1, Claude Fable 5.2, Claude Opus 5.6 and Claude Sonnet 5.6 do not appear among the supported models.